Chloé, a data engineer, wants her GitHub automation to use one particular Claude model and to be able to list the repository's issues. She tried writing those wishes into the request text, but she is after real settings, like the flags she would type on a command line.

The Claude Code GitHub Action has an input for that: `claude_args` passes CLI arguments to Claude Code. The `--model` argument selects the model, and `--allowedTools` allows the tools it names. Several arguments fit in one YAML block, placed under `with:` in the `anthropics/claude-code-action@v1` step. This example selects `claude-opus-5-5` and allows two GitHub MCP tools that list commits and issues:

```yaml
claude_args: |
  --model claude-opus-5-5
  --allowedTools "mcp__github__list_commits,mcp__github__list_issues"
```